A caller can tell that a Connector Request Block was removed from an HTTP 200 response whose `type` is `"connector_request_block_deleted"`, a value that never varies. The only other field, `directory_connector_id`, gives the `mcpd_`-prefixed ID of the directory connector that is no longer blocked. Together the two fields form the `BetaDeletedConnectorRequestBlock` object, returned by `DELETE /v1/organizations/connector_request_blocks/{directory_connector_id}` in the Claude API. This Delete Connector Request Block method is in the Connectors API, a beta limited to Claude Enterprise organizations without HIPAA readiness enabled.